`create`, `list`, and `archive` follow one pattern on two Anthropic Python SDK resources for Workload Identity Federation: service accounts (non-human identities) and issuers (registered OIDC providers). `create(...)` takes keyword arguments. `list(limit=20)` returns a result to loop over with `for`. `archive` takes the ID as a positional string and returns an object carrying `id` and `archived_at`. An `org:admin` OAuth token is required.

```python
import anthropic

client = anthropic.Anthropic()
accounts = client.organization.service_accounts

accounts.create(name="inference-worker", organization_role="developer")

for service_account in accounts.list(limit=20):
    print(f"{service_account.id}: {service_account.name}")

archived = accounts.archive("svac_01ABCDEFabcdef0123456789XY")
print(archived.id, archived.archived_at)
```